Application inference profiles in Amazon Bedrock let AWS billing group Claude apps gateway's spend by team. The AWS side has three steps:

1. Create a profile for each combination of team and model.
2. Tag every profile with its team, then activate the tag as a cost allocation tag.
3. Let the role that signs the upstream's Bedrock requests invoke the `application-inference-profile/*` ARNs. This is the gateway's principal, or the assumed role when `assume_role` is set.

After `gateway.yaml` maps team model ids to these profiles, billing groups the spend under the activated tag.